A recipe-planning app has a "Change direction" button. When a cook presses it, the agent stops building the weekly menu and then goes quiet. The developer expected it to ask what was wrong.

The silence comes from how `user.interrupt` works in Claude Managed Agents. This event halts the agent mid-task and puts the session in `idle`, but the agent does not see it as a message. To redirect the work, the client sends a follow-up `user` event explaining what to do instead. In this TypeScript example, the first call is the SDK's beta method and `sendMessage` is the app's own helper for sending a `user.message`:

```ts
await client.beta.sessions.events.send(sessionId, {
  events: [{ type: 'user.interrupt' }],
});
await sendMessage(sessionId, "Switch to a vegetarian menu for four people");
```

The button should therefore collect the cook's new instruction and pass it along after the interrupt.